**Is there a current Claude model that defaults to `high` effort the way Claude Opus 4.8 does? We'd like to compare against one.**

Claude Fable 5.2 does. It is the one model in the current lineup whose effort parameter defaults to `high` on the Claude API; Claude Opus 5.6, Claude Sonnet 5.6 and Claude Haiku 5.5 default to `medium`.

Price is the thing to weigh. Claude Fable 5.2 has the highest base price among current models, $8 per million input tokens and $40 per million output tokens, against $5 and $25 for Claude Opus 4.8. Its adaptive thinking, where the model decides how much to think, is always on. The limits match those of Claude Opus 4.8: a 1M-token context window and 128K max output on the synchronous Messages API.